Conference organizers want a speaker schedule, then a printed program based on it, each checked against its own criteria. The developer planned to submit both goals to the agent together.

A Claude Managed Agents session (beta, header `managed-agents-2026-04-01`) supports only one outcome at a time, an outcome being a target result with a rubric that a grader applies. Outcomes can be chained instead. Send `user.define_outcome` for the schedule, watch the event stream for its terminal `span.outcome_evaluation_end` event, and only then send a second `user.define_outcome` for the program. An end event with `needs_revision` is not the signal, since the agent starts another cycle after it.

The session retains the history of the prior outcome, so the schedule work is still there for the program. After the final evaluation, organizers can also continue the session conversationally for follow-up questions.